**Unlinking banks before leaving a paid Claude plan**

Banks linked to Claude remain linked after a subscription lapses, and only the user's own unlinking removes them. This matters for anyone who uses Personal Finance in Claude, since that feature becomes impossible to open when the paid plan is over. A subscriber with no intention of returning should do the unlinking during the time left on the plan, which for a cancelled Pro, Max, or Ultra subscription runs through the current billing period.